**How do I get rid of a memory store entirely, and can I get it back later?**

In the Claude API, you remove a memory store by sending an HTTP DELETE request to the beta endpoint `DELETE /v1/memory_stores/{memory_store_id}`, with the store's ID in place of the placeholder.

You cannot get it back. Deleting a store also deletes every memory inside it and every memory version, and the operation can't be undone. After a successful call, the store, its memories and their versions are no longer retrievable. Confirm that you have the right ID before you send the request, because one call removes the store and all of its contents together.